Swapping one plugin for another in a single update fails completely for a Claude organization that is restricted from adding to Claude Tag Bundles: the removal isn't applied while the addition is refused. Creating a domain entry meant to block access, or updating a credential to narrow it, meets the same restriction. In the Claude Tag API, a beta for Claude Enterprise organizations only, any added or updated credential or domain entry is treated as a request that adds, whereas repository and plugin replacements depend on whether they add or only remove.